Returning from a coffee break, a freelance web developer finds Claude Code waiting for approval. He approves one request and another appears. He has no idea how many more are lined up behind it.

Claude Code 2.1.286 added a count to the permission prompt for this case. When several permission requests stack up, the prompt shows a count such as "2 of 5", so he can see where he stands in the pile.

The release also made the prompts look more alike. The fetch, skill, file read, sandbox network, Claude in Chrome, workflow script and notebook edit permission prompts were improved to match the look of file edit prompts. The Bash, PowerShell and Monitor permission prompts now show the command between dashed lines, which also matches file edit prompts. When he reviews a shell request, the command is the text between those lines.